Before diffing payloads to explain why a Claude API loop keeps writing its entire conversation to the prompt cache, ask two questions. Is thinking on, with a model that strips earlier turns' thinking blocks? Does one turn add over 20 positions, exceeding the 20-block lookback window? Neither case shows up in a payload diff or in cache diagnostics. With both excluded, suspect a prefix rewritten ahead of the cache breakpoint. The `usage` reading that prompts this investigation is a conversation-sized `cache_creation_input_tokens` on each request.